Money is tight at a regional library system, where an agent built on Claude Opus 4.8 updates thousands of catalog entries in a desktop application. It currently sends 1080p screenshots, and the developer has been asked to bring the running cost down.

Smaller images are an option. For particularly cost-sensitive workloads in computer use, the capability through which the model operates a computer, 720p or 1366×768 images cost less and still show strong performance on Claude Opus 4.8. The 1080p setting is the one that internal testing found to balance performance and cost well, so the drop deserves a trial first.

The developer should run sample catalog updates at each size to find the ideal settings for this application. Experimenting with the effort parameter, which trades capability for speed and lower cost across `low`, `medium`, `high`, `xhigh` and `max`, can also help tune the model's behavior.